**Q: Scheduled listener, email-agent demo (claude-agent-sdk-demos). The handler gets no email. How do I read the mailbox?**

Query it yourself with `EmailAPI`. A listener in this demo is a TypeScript script under `agent/custom_scripts/listeners/`, and it can import the class, create an instance and search with a Gmail query string:

```typescript
import { EmailAPI } from "../../email-api";

const api = new EmailAPI();
const unread = await api.searchEmails({
  gmailQuery: "is:unread",
  limit: 100
});
```

That is how the `daily_summary` example gathers its data inside the handler: `gmailQuery: "is:unread"` selects unread mail, and `limit: 100` means it fetches at most 100 emails. The result is an array that the example then filters and counts to build its morning summary.